Three students share an office at a law school clinic. One asks where he should even begin reading on a new matter, another wants an overall plan for researching her issue, and a third has a folder of notes and wonders what he has missed.

All three situations are ones the `research-start` skill is meant for. It belongs to the legal-clinic plugin in Anthropic's anthropics/claude-for-legal repository, and its description says to use it when a student asks where to start researching, wants a research roadmap for an issue, or needs gaps identified in existing research. The student runs it with the legal issue as the argument:

```
/legal-clinic:research-start "habitability defense to nonpayment eviction in [State]"
```

The output is a set of leads for the student to verify, not authoritative citations.